Unreachable API, 4xx status, 5xx status: each of these outcomes of a Claude API call reaches TypeScript code as a subclass of one class, `Anthropic.APIError`, when the call goes through the Anthropic TypeScript SDK. That class in turn inherits from `AnthropicError`. Running out of time is modeled as a kind of connection problem, since the SDK defines `APIConnectionTimeoutError` as a subclass of `APIConnectionError`.

```typescript
try {
  await client.messages.create(params);
} catch (err) {
  if (err instanceof Anthropic.APIError) {
    // failed connection, or a 4xx or 5xx response
  }
}
```